**Two PHP services, two different Claude API versions**

Two PHP services can call Claude on the same afternoon and still be on different API versions. The deciding factor is not the date of the call. It is the release date of the SDK major version that each service has installed: requests follow whichever API version was current at that moment. A service still on a release older than 1.0.0 has not reached `2026-10-21`, since no earlier release uses it. This rule belongs to the Anthropic PHP SDK, `anthropic-ai/sdk`.